**MCP tool permission in the Claude Agent SDK**

MCP tools, which are tools supplied by Model Context Protocol servers, need explicit permission before Claude can use them in the Claude Agent SDK. Registering a server in `mcpServers` doesn't grant it. Lacking permission, Claude sees that the tools are available but is unable to call them. The `allowedTools` option auto-approves MCP tools, as in this TypeScript configuration:

```typescript
options: {
  mcpServers: {
    "claude-code-docs": {
      type: "http",
      url: "https://code.claude.com/docs/mcp"
    }
  },
  allowedTools: ["mcp__claude-code-docs__*"]
}
```